**Allowed websites (allowed domains) in Claude Science**

Allowed websites, which may appear as allowed domains, are what to look for when you want Claude to reach a site that no Claude Science plugin covers. On a Pro, Max, or Ultra plan, look for them in **Settings > Capabilities**. On Team and Enterprise plans, ask an Owner instead. Claude Science is in beta and needs a paid Claude plan.